The memory tool in the Claude API is orthogonal to the other tools in a request, which means that adding it leaves their behavior unchanged. What it contributes is a place where Claude can write facts down and retrieve them later. Those facts would otherwise be lost when the context window resets. An agent using bash or web search, for instance, gets the same behavior from those tools whether or not memory is present.